Canva AI is a fully agentic, conversational platform that leverages Claude. That characterization comes from the description of a Code w/ Claude 2026 session devoted to the product, which also puts its audience at tens of millions of users a month. The session is titled "Inside Canva AI: Architecting an agentic system for tens of millions of users," and its speaker is Danny Wu, Head of AI Products.